**`printf '%s' "$body" | ant ...` for secrets**

Piping from `printf` is the way to pass a body to Anthropic's `ant` CLI for the Claude API when a required field holds a secret. An example is `auth` on `ant beta:vaults:credentials create` (vaults are a beta resource). A here-string (`<<<"$body"`) can place the body in a temp file, so the pipe is used instead.

```sh
printf '%s' "$body" | ant beta:vaults:credentials create ...
```

Pipes can be missed, as `ant` waits at most 10 ms for stdin, but if it misses this body it stops and sends nothing.